**Q: All ten of our Chat + Claude Code seats are taken. I want to trade two people, one off and one on. Surely that doesn't need an eleventh seat?**

It doesn't. On a legacy Claude Enterprise plan with Chat and Chat + Claude Code seats, use "No seat assigned," the status that temporarily removes a member's seat, to free one first. Say User A has Chat + Claude Code and User B has Chat. In Organization settings > Members:

1. Set User A to "No seat assigned." One Chat + Claude Code seat is now free.
2. Set User B to "Chat + Claude Code." B takes the freed seat.
3. Set User A to "Chat."

Keep that order, since upgrading User B while every seat is assigned brings up a purchase prompt.